The Driver, a column in the commentary table of Anthropic's variance-commentary skill (GitHub repository anthropics/financial-services), is a single sentence that explains a line's movement from underlying activity. It must say why the line moved instead of restating what the number did. The skill illustrates the difference with a pair of examples: it prefers "Cloud spend up $1.2M on incremental GPU reservations for the May launch" to "Cloud spend increased $1.2M (18%)."